Months ago, someone at a car rental company copied the agents' signing keys into the login server's settings by hand. A new set of keys has now arrived by email, and the administrator plans to add it whenever there is time.

Those keys verify workload authorization grants, the JWTs that a self-hosted Claude Managed Agents deployment signs and trades for access tokens. An OAuth authorization server trusts the deployment through two things from its operator: the deployment's issuer URL and the key set at its `jwks_uri`. Both are trusted for grants.

How the key set stays current depends on how it got there. A pasted set, like this one, is replaced at once with each whole new set, and the copy in any registered client is replaced too. If the administrator switches to fetching the set, the server keeps each fetched copy for 5 minutes at most.